The web fetch tool is added to a Messages API call through the `tools` argument of `client.messages.create` in the Python SDK, with the URL placed in a user message. This example uses `claude-opus-5-6` and the basic version, `web_fetch_20250910`, limited to five fetches:

```python
client = anthropic.Anthropic()

response = client.messages.create(
    model="claude-opus-5-6",
    max_tokens=4096,
    messages=[
        {
            "role": "user",
            "content": "Please analyze the content at https://example.com/article",
        }
    ],
    tools=[{"type": "web_fetch_20250910", "name": "web_fetch", "max_uses": 5}],
)
print(response)
```

Replacing the entry with `{"type": "web_fetch_20260318", "name": "web_fetch"}` adds dynamic filtering, in which Claude filters fetched content with code.